A comic-book lettering service assumes that switching automatic deletion back on gives every dormant project a fresh week. Its operator paused idle cleanup in self-hosted Claude Managed Agents during a rollback, left it off for 12 days, and is about to reapply a 7-day limit.

No fresh week is granted. Idle cleanup deletes a session's `/workspace` files once the session has been idle for the set time, and days with cleanup off count as idle time. A session that nobody touched during those 12 days is already past a 7-day limit. Within minutes of applying the limit, the service can lose the `/workspace` files of every session that is past it.

The operator should copy the files worth keeping first. Cleanup should also remain off while the deployment runs 0.17.x or earlier, or until the usual idle limit has passed since any backup restore.